**Building a throttle for the Claude API: some of our jobs send huge prompts, others generate long text. Which headers should each one watch?**

The Claude API reports the two directions in separate response headers. Prompt-heavy jobs should read `anthropic-ratelimit-input-tokens-limit`, `anthropic-ratelimit-input-tokens-remaining` and `anthropic-ratelimit-input-tokens-reset`. Generation-heavy jobs should read `anthropic-ratelimit-output-tokens-limit`, `anthropic-ratelimit-output-tokens-remaining` and `anthropic-ratelimit-output-tokens-reset`. The suffixes mean the same thing in both sets. `-limit` is the maximum number of tokens of that kind allowed within any rate limit period. `-remaining` is what is left before you are rate limited, rounded to the nearest thousand, so your throttle should treat it as approximate. `-reset` is the time, in RFC 3339 format, when that limit is fully replenished.